Six months after launch, a ticket-resale marketplace is tidying up. Its operations engineer has moved almost everything into declarative configuration, and the leftovers are Claude Platform resources that developers created by hand during the rush. He assumes he must delete and rebuild them to bring them under management.

Rebuilding is avoidable. Claude Platform resources can be managed with Terraform, and importing existing resources is supported, so the hand-made ones can be brought in through import. One detail affects planning: the credentials needed depend on the kind of resource, so a credential that serves one kind should not be assumed to serve all of them. A sensible order is to list the existing resources by kind, look up the credentials and Terraform behavior for each kind in the Terraform docs on platform.claude.com, and then import.